**Giving users something to read while Claude works on a hard question**

People waiting on a difficult question can be shown activity before the final reply is ready. With the Claude API and a supported model such as `claude-sonnet-5-6`, an application can receive the response as a stream, render a summarized version of the reasoning piece by piece, and follow it with the answer text. This pattern is known as streaming thinking summaries, and it relies on the stable thinking feature. The text on screen will not match `usage.output_tokens`, since that billed number covers the complete thinking and not just the visible summary.